**Q: How do I start a TypeScript MCP server locally over stdio, and what should happen if the API key isn't set?**

The example in the Node/TypeScript MCP guide of Anthropic's mcp-builder skill (anthropics/skills, for projects already on v1 of `@modelcontextprotocol/sdk`) uses stdio for local runs. It creates a `StdioServerTransport`, connects the `McpServer` instance `server` to it, and writes status messages with `console.error`. Before connecting, it checks for the required API key environment variable and calls `process.exit(1)` if it is missing. The example's HTTP startup function, `runHTTP`, begins with the same check.

```typescript
async function runStdio() {
  if (!process.env.EXAMPLE_API_KEY) {
    console.error("ERROR: EXAMPLE_API_KEY environment variable is required");
    process.exit(1);
  }

  const transport = new StdioServerTransport();
  await server.connect(transport);
  console.error("MCP server running via stdio");
}
```